**I manage spend on our Claude for Enterprise account and told everyone to cut CLAUDE.md to the bone, since we pay full price for it on every message. Was that right?**

Not for that reason. Claude Code applies prompt caching to the `CLAUDE.md` instruction file, so for Claude for Enterprise customers a sizeable file costs full tokens once per session, plus once after any idle gap long enough for the cache to expire. Editing the file also invalidates the cache. In the Enterprise usage dashboard, its footprint appears almost entirely as cache-read tokens rather than standard input tokens.

A lean file is still worthwhile for context-window space and signal-to-noise, but nobody has to ration lines purely to control per-message spend.